**A conversation about reporting with a parent organization's key**

Priya had just received a parent organization's key for Claude's usage and cost analytics API, where reports by project and tag are in beta (header value `analytics-usage-cost-2026-08-24`). She asked Tomas what it could do.

"It reports across all the child organizations," Tomas said. "Projects work, on one condition. If you group by `claude_project_id` or filter by `claude_project_ids`, every organization that the request reads needs access to project tags. One without access gets you a `400`."

"And if one lacks it?"

"Name the others in `organization_ids`, which is `organization_ids[]` in cURL. That leaves it out."

Priya wanted hourly buckets per project, split by `model`. Tomas said neither was available with that key. Its project grouping is held to the first row of the limits: `time_bucket_width` of `1d` or not set, 31 days at most, and no other dimension. Anything beyond that returns a `400` error.

"Then I'll group by our `cost_code` tag."

"That fails too. Every organization has its own tags, so tag grouping and tag filtering need each child organization's Analytics API key. Project names need those keys as well, because the parent key can't call Get Chat Project Usage or Get Project Usage."

She asked whether chat and session tags, the `claude_apps` form, were an exception. They weren't. Tomas explained that they follow the project tag rules for parent keys, for keys and values, and for request logs.

"What's the log rule?"

"A filter puts the key and the value in the URL, where request logs can record them. To keep the value out, group by the tag within the grouping limits and read that value's rows. The key is still in the URL."